Autosheet is a Claude marketplace plugin whose agent works directly in Google Sheets, and two of its everyday tasks concern how data is arranged. First, it can clean up data and restructure it into organized rows, columns and sheets. Second, it can take multiple spreadsheets and consolidate them into one. A user requests either task by describing it to Claude in plain language.